Adding a value that a project tag key's list already holds does not alter it in the Claude API: the existing value comes back unchanged. If that value had been archived, adding it again leaves it archived. For this reason the API reference tells callers to look at `archived_at` in the response. The behavior belongs to the beta call that puts values on a tag key's list, Add Project Tag Value, documented under Apps in the organization reference.

```
POST /v1/organizations/apps/project_tag_keys/{project_tag_key_id}/values
```